Embeddings, when applied to text, convert words into numbers so that an application can measure how close two passages are in meaning. This measure is called semantic similarity. Typical uses include search, recommendations, and anomaly detection. In a project built on Claude Platform, the embeddings themselves come from an outside provider such as Voyage AI by MongoDB, since Anthropic offers no embedding model.